Criterion direction, in the trade-study-report skill of Anthropic's Claude for Manufacturing plugin, is whether a lower or a higher value wins on a given criterion. Mass, cost, lead time and defect rate are lower-is-better; stiffness, first-pass yield and demonstrated margin are higher-is-better. The skill tells Claude to state the direction explicitly, per criterion, before computing a single weighted total, and to say it plainly even for the obvious ones.